The Canva plugin for Claude can act on the comments left on a Canva design. A user can ask it to read the design's comment threads and apply the suggested changes automatically. Implementing comment feedback in this way is one of the plugin's six specialized skills. The plugin's marketplace listing also states that all edits go through a preview-and-approve flow before being committed.